**Create Bundle and repeated requests**

Create Bundle, the Claude Tag endpoint in Anthropic's beta Organization API that makes a new Bundle, allows two Bundles to have the same `display_name`. Sending the request again therefore creates a second Bundle.

```
POST /v1/organizations/claude_tag/bundles
```

After a timeout or a 5xx error, Anthropic's API reference advises waiting briefly and then listing the Bundles before sending the request again. The listing is done with List Bundles:

```
GET /v1/organizations/claude_tag/bundles
```